**Protecting work done on the new device before a reimport**

Work created or edited on the new device isn't restored by importing a fresh export into Claude Desktop on third-party (3P). A user who is about to clear out sessions with missing files should therefore save copies there of the live artifacts, designs, and slide decks they want, then open the copies to verify them. The risk comes from the delete action: a chat takes its live artifacts, designs, and decks with it, and both chats and tasks lose whatever was added after the import.